After an update, Malik's alerting script for his team's Claude Code self-hosted runner stopped catching rejected sessions. It had searched the orchestrator's logs for the text `retryable=true:`.

Claude Code 2.1.318 changed the orchestrator's log lines in two ways. The `nack session=…` line now ends its fields with `reason=…` after `retryable=…`, so scripts that match `retryable=true:` or `retryable=false:` need updating. The `ok session=…` line now prints at every log level on stdout, where it was previously debug only and on stderr, and it has `reason=…` after `jti=…`. Malik rewrites his pattern to expect `reason=…` after the `retryable=…` field, and he reads `ok session=…` lines from stdout.